**Uploading a skill straight from a cloned repository**

Yuto, a data analyst, packed up a cloned project folder and uploaded it as a skill in Claude Desktop on third-party (3P). The app wouldn't save it, though the text was small.

His organization has skill scanning on, and that security check restricts what a skill may contain. Claude Desktop doesn't save a skill that includes a `.git` folder, a `.zip` file inside the upload, or a file of an unknown kind that isn't UTF-8 text. Yuto's clone had a `.git` folder.

Older versions refuse more. Before Claude Desktop 20.24353.0, any other version-control, build, or dependency folder is also rejected, such as `dist`, `node_modules`, or `.venv`. Before 20.10192.0, so are `.so`, `.pyc`, `.pyo`, and `.node` files. Yuto removes whichever items his version rejects and uploads the skill again.